Saying yes or no to a Claude Enterprise member who wants more room to spend is a single `POST` on that member's request: `/v1/organizations/spend_limit_increase_requests/{id}/approve` grants it and `/v1/organizations/spend_limit_increase_requests/{id}/deny` refuses it. Before deciding, the admin gathers context with `GET /v1/organizations/spend_limit_increase_requests/{id}` for one request, or with `GET /v1/organizations/spend_limit_increase_requests` for the list. These four calls are the spend limit increase requests resource of the Spend Limits API.